An IT administrator at a Kyoto software company pays for Claude with a corporate card. After hearing that a Japanese tax now applies, he worries that the charges will switch to another currency and break his monthly reconciliation. The finance team, meanwhile, asks where it can see the tax in yen.

Neither side needs a workaround. The 10% Japanese consumption tax (JCT), which Anthropic applies to invoices for Japanese customers from April 1, 2026, leaves the billing currency unchanged, so the company continues to be billed in the currency it had before. The yen figure appears on the Tax Qualified Invoice (TQI), where Anthropic shows the JCT amount in Japanese Yen (JPY). The administrator can keep his reconciliation in the existing currency and give finance the TQI.